**Letting git clone a marketplace when the revocation check can't complete**

On Windows, an administrator can let git clone a Claude Desktop on 3P plugin marketplace past the error `CRYPT_E_NO_REVOCATION_CHECK (0x80092012)` while still rejecting certificates that Windows finds revoked. The change covers one server only, so git's other connections behave as before. It takes two system-level settings, entered on every device from an administrator terminal:

```powershell
git config --system http.https://github.com/.sslBackend schannel
git config --system http.https://github.com/.schannelCheckRevoke best-effort
```

For an entry with `"source": "git"`, the address changes to `https://`, the host and any port from its `url`, and a closing slash.